**The log of my self-hosted Managed Agents server keeps showing `waits for an open run`. I toggled risk detection off and back on to reset it, and nothing changed. What did I do wrong?**

You did nothing wrong, but that toggle doesn't clear a stuck check. When the server crashes in the middle of a risk detection check, that check blocks new checks until it clears. The log can show `waits for an open run` in the meantime.

The fix is to wait. The blocked check clears 20 hours after it started, counted from the start of the check and not from the crash. For example, a check that started at 2:00 PM clears at 10:00 AM the next day.